**Pull request comments: renewal job for a Claude Enterprise MCP tunnel on Docker Compose**

Proposed crontab entry, installed for a user without Docker access, on an install that uses the **Setup token** option:

```text
0 2 1 * * cd /srv/mcp-tunnel && API_TOKEN=$(cat /srv/setup-token) docker compose run --rm -T -e API_TOKEN setup renew-cert --output=dir:/data --renew-before=720h
```

**Comment 1: drop the setup token.** Certificate renewals don't need it, and the running stack doesn't either; the stack's credential is the connect token in `data/connect-token`. A setup token that is neither revoked nor expired lets its holder add or revoke a CA on the tunnel. Ask an Owner to revoke it now, since setup has already passed.

**Comment 2: run daily, not monthly.** The server certificate lasts 90 days, and `renew-cert` with `--renew-before=720h` renews it when 30 days or less remain. The command is meant to be scheduled every day.

**Comment 3: wrong user.** The job calls `docker compose`, so it has to run as a user with access to Docker.

**Comment 4: failures are silent.** Add an alert for a failed run.

Suggested entry, where `alert-team` is our own script:

```text
0 2 * * * cd /srv/mcp-tunnel && docker compose run --rm -T setup renew-cert --output=dir:/data --renew-before=720h || /usr/local/bin/alert-team
```

**Comment 5: scope.** Roll this job out to installs that use a setup token or their own CA. An install that uses its own server certificate is the only kind that goes without it.